A game studio reshuffles its teams whenever a title ships. A tools engineer keeps a spreadsheet of who belongs to the art, audio and engine groups in Claude Enterprise, and it is always a few moves out of date. She would rather have the studio's staffing tool update those groups directly.

The group scopes in Admin API user management fit this job. A scope is a named permission held by an Enterprise Admin API key. With `read:rbac_groups`, the key reads groups and their members, which is enough to replace the spreadsheet with a live view. With `write:rbac_groups`, it can create, rename and delete groups, and add and remove group members.

To open a group for a new title, move people in, and check the result afterwards, the key should hold both scopes, since the write scope alone doesn't cover reading. The primary owner selects them.